A market-research product fans work out to many helper agents, one per competitor, inside a single session. Its developer knows about the cap on helper threads, so she holds back a few slots for the times when the lead agent asks a stronger model to review its plan.

She can release those slots. In Claude Managed Agents (beta) multiagent sessions, there is a limit of 25 child threads, and advisor threads are exempt from it. An advisor is the model that the primary thread consults mid-turn, enabled in the agent's `multiagent` block with `"advisor": {"type": "enabled", "model": "<model id>"}`. Each consultation runs as a platform-spawned thread named `anthropic.advisor` that terminates itself when done.

Advisor threads still show up in the session's thread list. Any counter she keeps against the limit of 25 should skip the entries whose `agent` has `"type": "advisor"`.